**Our company starts processes through its own launcher. I figured I'd just `export CLAUDE_CODE_PROCESS_WRAPPER` in my shell profile, or commit it to the repo's Claude Code settings. Will that work?**

Neither is the right place. `CLAUDE_CODE_PROCESS_WRAPPER` belongs in the `env` block of user settings or managed settings, so that the detached background service inherits it. A shell export is the wrong route, and project and local settings can't set it at all. For user settings, edit `~/.claude/settings.json`:

```json
{
  "env": {
    "CLAUDE_CODE_PROCESS_WRAPPER": "/opt/corp/launcher"
  }
}
```

The value is an argv prefix. Claude Code uses it to launch the processes that it starts from its own binary, such as the background service hosting agent view sessions. The variable requires Claude Code v2.1.208 or later and is ignored on Windows.